**Retrying with a fallback credit token**

A fallback credit token originates in a Claude request made without Resumable Messages, the beta enabled by the header `resumption-2026-10-08`. The retry that carries it should match the original on this point and leave `resumption` out. When Resumable Messages sees the fallback credit token with no resumption token beside it, the response is a 400 error, and `error.details.error_code` reads `resumption_token_required`.